A greeting-card shop generates two-line verses with Claude Opus 5 and wants the verse straight away, with no reasoning step beforehand. Leaving `thinking` out of the request does not achieve that, because Claude Opus 5 thinks by default and an omitted field runs adaptive thinking. The Claude API does let this model switch thinking off, on one condition: `output_config.effort`, the depth setting, must be `high` or lower.

```typescript
const response = await client.messages.create({
  model: MODEL_ID, // Claude Opus 5
  max_tokens: 16000,
  thinking: { type: "disabled" },
  output_config: { effort: "medium" },
  messages: [{ role: "user", content: "A verse for a colleague's retirement." }],
});
```

In this TypeScript call, `low`, `medium` and `high` are all accepted. Raising the effort to `xhigh` or `max` while thinking is disabled returns a 400. The option does not carry over to Claude Opus 5.6, Claude Sonnet 5.6 or Claude Opus 5.5, which reject `disabled` at every effort.